**Skills in Claude Code: when their content loads**

Skills in Claude Code, Anthropic's agentic assistant that runs in the terminal, load on demand. At the start of a session, Claude sees the description of each skill, but not its full content. That full content enters the context window only when the skill is used. The context window is the space that holds conversation history, file contents, command outputs and instructions, and it fills up as you work. Skills are therefore one of the features, beyond compaction, that control what loads into context.